**Reference: the 24 tools of the Twelve Data connector**

Through the Twelve Data connector, found in the Claude marketplace, Claude reaches global financial market data by way of one AI-powered interface. The data spans real-time prices, 100+ technical indicators and fundamentals for stocks, forex, crypto and ETFs. The connector exposes 24 tools. Its listing gives them alphabetically, and they are grouped here by subject as their names suggest.

**Prices and market data (9 tools)**
- `get_price`
- `get_quote`
- `get_time_series`
- `get_technical_indicator`
- `get_earliest_timestamp`
- `get_market_state`
- `get_market_movers`
- `get_market_cap`
- `currency_conversion`

**Companies and corporate events (10 tools)**
- `get_company_info`
- `get_company_news`
- `get_financials`
- `get_statistics`
- `get_analyst_data`
- `get_earnings`
- `get_dividends`
- `get_splits`
- `get_ipo_calendar`
- `get_regulatory_data`

**Funds and reference data (3 tools)**
- `get_etf_data`
- `get_mutual_fund_data`
- `get_reference_data`

**Remaining tools (2 tools)**
- `auth_status`
- `get_api_usage`

The four groups add up as 9 + 10 + 3 + 2 = 24. Of these names, 22 begin with `get_`; the exceptions are `auth_status` and `currency_conversion`. One tool name refers to technical indicators, the singular `get_technical_indicator`, while the company and corporate-event group is the largest. ETFs and mutual funds each have a separately named tool.